**`expectedName` when moving a plugin marketplace**

`expectedName` also serves to move a marketplace in Claude Desktop on 3P (third-party deployments). Changing the `url`, `repo` or `path` of an `allowedPluginMarketplaces` entry counts as removing the marketplace, which uninstalls the plugins users installed from it. A change to `ref` doesn't. To avoid the uninstall, set the new entry's `expectedName` to the old marketplace's manifest name in the same change that removes the old entry. Match the letter case and leave it set. Plugins held under the same names then normally stay installed, with some exceptions.

```json
{
  "source": "github",
  "repo": "example-org/new-location",
  "expectedName": "Old-Manifest-Name"
}
```